# Self-test: predict the Claude API response

Decide what each request returns, then read the answer.

**1. A Claude Sonnet 5.5 executor (the model running the request) has an advisor tool whose `model` is Claude Sonnet 5.**
It returns a 400. Claude Opus 4.8, Claude Opus 4.7, Claude Opus 4.6 and Sonnet 4.6 fail as advisors for this executor too.

**2. A Claude Sonnet 5.5 conversation has its system prompt edited, then replays an earlier thinking block with `prefix_mismatch_behavior` unset.**
The outcome is not fixed. The preserved-thinking history-editing check, which detects a changed system prompt, tool list or earlier message, applies to Claude Sonnet 5.5 thinking blocks. With the setting unset, a request that fails the check might or might not get the 400.

**3. A Claude Sonnet 5.5 request turns thinking off and includes `block_binding`.**
It returns a 400, because this model accepts `block_binding` only with thinking on.

**4. A strict-tool schema containing `nullable` goes to Claude Opus 5.6.**
It returns a 400, since `nullable` is not part of JSON Schema. Claude Sonnet 5.6 behaves the same, and structured-output schemas face the same rule.

**5. A Claude Sonnet 5.6 request sets `speed: "fast"`.**
It returns a 400 unless the Fast Mode page lists it for the platform. The same condition holds for Claude Opus 5.6.

**6. An assistant prefill is sent to Claude Haiku 4.5, then to Claude Haiku 5.5.**
Claude Haiku 4.5 accepts it on every API version, as it does `budget_tokens`. Claude Haiku 5.5 returns a 400 for either.

**7. A default `temperature` goes to Claude Haiku 5.5 on API version `2026-10-21`.**
It returns a 400, as any `temperature`, `top_p` or `top_k` value does on that version. Earlier, the model rejects non-default `temperature` or `top_p` and any `top_k`. Claude Haiku 4.5 accepts sampling parameters only on `2023-06-01`.